Risk managers who have follow-up questions about the morning's commentary can get answers that draw on the context of earlier days, and a log records the reasoning behind all of the agent's output. Both features belong to the agent that drafts daily risk commentary, as Anthropic describes it in the middle-office risk management chapter of "The AI investment firm".